Claude Desktop users who want to bring in their claude.ai conversations, or local sessions that were left out when the fleet migrated to the Enterprise Admin Console, do so with the import wizard. An admin has to allow this first, because the setting starts turned off. On the console's **Capabilities** page, under **Claude.ai data import**, the admin turns on the **Enable import** switch.